Field technicians who service commercial ovens ask a support tool questions about long equipment manuals. They complain that an answer is of little use unless it tells them which page to open.

The manuals are PDF files with real text in them, which is what the PDF document type of Claude API citations is best for. With `"citations": {"enabled": true}` on the `document` block that holds the manual, the API extracts the PDF's text and chunks it into sentences. The developer does not have to run a separate text extraction step first.

The citations that come back with Claude's answer identify locations by page number. Page numbers are 1-indexed, so the first page of the file is page 1. This differs from plain text documents, which are cited by character indices that start at 0.